What happens to an operator instruction inserted at turn ten of a Claude conversation once the model has answered? The server keeps none of it after the response. The instruction travels as part of the `/v1/messages` request and follows the standard inference path. The feature behind this is mid-conversation system messages, `role: "system"` entries inside `messages` on supported models, classed as a request-shape capability of the Messages API. Its zero data retention (ZDR) status is eligible, subject to restrictions for Covered Models.